**We have a second Slack workspace to hook up to Claude Tag. I also thought I'd disconnect the first one for a bit and reconnect later, since that should be harmless. Where do I do both?**

Both actions are under **Connected workspaces** on the **Slack** page. Go to `claude.ai/admin-settings/claude-tag`, open the **Channels** tab under **Claude's access**, and select **Slack**. From there you can pair another workspace with Claude Tag or disconnect one.

Disconnecting isn't harmless, though. It permanently deletes that workspace's Claude data, so don't treat it as a temporary pause. Claude Tag has a separate off switch, **Enable Claude Tag in Slack**, at the top of the admin page; it's organization-wide and also turns off direct messages.